Allow or deny: those are the two verdicts that an organization's security server can return when Claude Enterprise submits a prompt for inspection. What the server receives is the prompt plus its surrounding context, and it receives them ahead of any generation by the model. Claude waits, going forward only after a verdict has come back. This sequence is how Anthropic's inference hooks feature, in beta since August 5, 2026, handles prompts.